**Which half of the search does what**

Tomás has inherited a recipe-and-supplier assistant from a colleague at a catering firm. Each question triggers two lookups, and he is tempted to delete one as a duplicate.

They aren't duplicates. The design is hybrid search in a RAG (retrieval-augmented generation) pipeline, as taught in the Claude Academy course "Building with the Claude API", and each half has its own job:

- **Semantic search** uses embeddings and a vector database to find conceptually related content. It suits a chef who asks for "light summer starters".
- **Lexical search** uses classic text search to find exact term matches. It suits a buyer who types a supplier's product code.

The two run in parallel on the same question, and their results are merged. Removing the lexical half would leave only conceptual similarity, which can miss exact terms, so Tomás keeps both.